**My Claude Code workflow makes 40 `agent()` calls. I figured all 40 would start together, but most of them just sit there. Is it stuck?**

That waiting is normal. By default, a single Claude Code workflow run executes up to 16 agents at once, and fewer when Claude Code has fewer CPUs available. The remaining `agent()` calls are queued, and each waits for a free slot. With 40 calls, at most 16 run at a time under the default, and on a machine with few CPUs you may see a smaller number.

To change the limit, Claude Code v2.1.269 or later offers `CLAUDE_CODE_WORKFLOW_MAX_CONCURRENT_AGENTS`, which takes a value from `1` to `256`. Higher values use more memory.